**Where test records come from**

Tens, hundreds or even thousands of records might be used when a prompt is evaluated in a real-world setting. You don't have to write those sample inputs yourself, because Claude can generate them; assembling them by hand is the other option. Whichever route you take, the resulting collection is the evaluation dataset in the prompt evaluation workflow taught in the Claude Academy course on Claude with Amazon Bedrock.